A streaming-music company's engineer has the proxy's root certificate and a Dockerfile ready. Her habit is to build on a laptop with default settings and overwrite the same tag every time.

Building an MCP tunnel image for Claude Enterprise calls for an explicit platform, a verified base digest, and a fresh tag. From the directory holding the Dockerfile and the forward proxy's certificate authority (CA) certificate, she runs:

```bash
docker build --platform linux/amd64 --build-arg IMAGE=us-docker.pkg.dev/anthropic-public-registry/images/tunnel-gateway@<gateway-digest> \
  -t registry.example.corp/tunnel-gateway:<chart-version>-1 . &&
  docker push registry.example.corp/tunnel-gateway:<chart-version>-1
```

She replaces `linux/amd64` with the platform of her nodes or host, `<gateway-digest>` with the digest that passed cosign verification, and `registry.example.corp` with her own registry. `<chart-version>-1` stands for a new tag of her choice for each build. If her inspection choice also needs `tunnel-client`, she repeats the commands with that image name and `<client-digest>`.